**How small can the uncached remainder get?**

Under 1% of input went uncached in coding requests on the Claude API that already held 25 or more tool calls, according to a six-hour sample that Anthropic took; 92% was read from the prompt cache and 7% was written to it. Whole days of agent traffic came close to that picture as well. In August 2026, coding organizations at the high end read at least 95.9% of a day's input from the cache, while support, research, data and other agents reached 94.2% to 94.8%. Those levels mark the top decile of agent-loop organization-days.